**I want to script `cma-server check-gateway` for our self-hosted Claude Managed Agents setup. How do I tell a pass from a failure?**

Use the exit code: `0` means the run passed and `1` means it failed. The command tests an MCP gateway by sending it valid and invalid agent identity tokens, and it prints a line per request showing how the gateway answered.

On success, those lines are followed by one beginning with `check-gateway: PASS`. On failure, a line beginning with `check-gateway:` explains what went wrong. Both outcomes share the `check-gateway:` prefix, so a script that matches text should look for the full `check-gateway: PASS`.

```bash
./cma-server check-gateway -config check-gateway.yaml -agent agent_011CYm1BLqPXpQRk5khsSXrs \
  -url https://mcp-gateway.example.com/tickets
echo "exit code: $?"
```